Budgeting for Claude web searches by treating the configured cap as a per-turn maximum can undercount in one situation. With a cap of 5, a turn could make 5 searches in one request and more in the request that resumes it, because the limit is applied request by request. This happens when the turn is resumed with a resumption token from Resumable Messages, a beta feature of the Claude API. In that case the web search tool's `max_uses` no longer bounds the turn as a whole.